**Q: Got a 400 removing an RBAC group member through the Claude API. Which endpoint-specific codes come with that status?**

The Remove RBAC Group Member endpoint, `DELETE /v1/organizations/rbac_groups/{rbac_group_id}/members/{user_id}`, has two codes tied to HTTP status 400:

- `rbac_group_grants_owner_access`
- `rbac_group_owner_access_unconfirmed`

Look at `error.details.error_code` in the response body to see whether you received one of them. The endpoint can return the Claude API's general HTTP errors as well, so don't assume that every failure carries one of these two values. This endpoint is part of the RBAC Groups API, which is for Claude Enterprise organizations only.